An advisor is about to trim a client's stock fund, and the arithmetic says to sell 41.6 shares. She wonders whether that number can go on an order as it stands. The portfolio-rebalance-review skill in Anthropic's Claude for Financial Advisors plugin addresses this before the draft rebalance plan is finalized. It tells Claude to run an execution feasibility check, which looks at whether the drafted trades can be carried out in practice, and its rule is to flag an issue rather than silently assume it away. Where a computed share count is fractional, Claude is to note that fact and suggest either whole shares or a dollar-based order. That suggestion carries a condition: it applies if the custodian supports such an order. The advisor sees the flag in the draft and decides how the order should be sized.